**Q: Syntax for running amendment history in the commercial-legal plugin?**

The command in Anthropic's claude-for-legal commercial-legal plugin is `/commercial-legal:amendment-history`. You can pass one or more files as arguments, the base agreement plus each amendment:

```
/commercial-legal:amendment-history acme-msa.pdf amendment-1.pdf amendment-2.pdf
```

To trace a single clause, add `--provision <clause name>`:

```
/commercial-legal:amendment-history --provision indemnity
```

You can also run the command and paste the agreement and amendment text after it:

```
/commercial-legal:amendment-history
[paste agreement and amendment text]
```

Naming a provision produces a trace of that clause to its current controlling language, and naming none produces a summary of all changes across the contract.